Most responses on a Claude message thread with threshold compaction (beta) enabled look ordinary, until one arrives in which the API has summarized the conversation and stopped. Since any request might be the one whose input tokens reach the trigger, client code inspects every response. The sign is a `compaction` block, normally paired with `stop_reason` `"compaction"`. Before building a new thread on it, confirm that a summary was written: `content` set to `null` means there is none. The behavior comes from the `compact_20260112` edit.